**Zoom MCP has no deterministic meeting CRUD tools**

The Zoom plugin is a Claude plugin for planning, building and debugging Zoom integrations, kept in the `partner-built` folder of Anthropic's `knowledge-work-plugins` GitHub repository. Its `zoom-mcp` skill includes an example file, `examples/meeting-lifecycle.md`, titled "Meeting Lifecycle — Use REST for CRUD". That file states a limit of Zoom MCP, the set of Zoom tools Claude reaches through MCP: the current surface does **not** expose deterministic tools to create, update, list or delete meetings. The word "current" matters, since the statement describes the tool surface at the time the file was written.